Failure inside a tool reaches the model as text, whichever of two throwing styles is used in the `run` function of a tool made with the Anthropic TypeScript SDK's beta helper `betaZodTool`. Throwing a standard JavaScript `Error` works, and its message becomes a text content block. The SDK also has a dedicated class for the purpose. It takes a string or text blocks and nothing else, because the Claude API refuses error results that hold other content. That class is `ToolError`:

```typescript
import { ToolError } from "@anthropic-ai/sdk/resources/beta/messages";

// inside run
throw new ToolError(`Invalid URL: ${input.url}`);
```